A property management company owns all its iPads and has enrolled them in Microsoft Intune. Grace, the administrator, wants the managed Claude app to appear by itself on every leasing agent's tablet, while maintenance staff should get it only if they choose to.

Claude for Intune, the managed version of Claude for iOS for Enterprise plan organizations, allows both arrangements on company-owned devices enrolled in Intune. Grace adds it in the Microsoft Intune admin center as an iOS store app, then assigns it to user groups or device groups.

The assignment type decides what happens. Groups placed under Required get the app installed automatically, which suits the leasing agents. Groups placed under Available for enrolled devices install it themselves from Company Portal, which suits maintenance. Before anyone signs in, Grace creates an app-protection policy covering both teams, since employees without one are signed out right away.